A museum's digital team buys Claude through Claude Models on Google Cloud (Anthropic managed). It has an exhibit Q&A kiosk today and plans a longer-running assistant that cross-checks catalog records. Both should work problems through before replying, and the team lead wonders whether the second project needs another provider.

It doesn't. The capability is thinking, which lets Claude reason before it answers. On Claude Models on Google Cloud (Anthropic managed), it is available for all models in both the Messages API and Managed Agents. The Claude API and Claude Platform on AWS have the same coverage.

The kiosk can call the Messages API, where thinking is on by default and the `thinking` field turns it on for a model that starts with it off. The catalog assistant can run on Managed Agents, where thinking is always on and the agent definition has no `thinking` field.